**Why `git bisect run` is refused in some Claude Code sessions**

An agent or session that tries `git bisect run`, `git maintenance register`, `git maintenance start` or one of `scalar`'s set-up commands can be turned down, and it learns along with the refusal which options remain open. This happens when it is working in an isolated worktree, and it dates from the November 13, 2026 release, Claude Code 2.1.325, which changed worktree isolation.